After his morning message sweep in Claude Cowork, a logistics coordinator finds reply drafts waiting in Slack and in Gmail. He opens Microsoft Teams expecting the same and finds nothing, so he suspects that his setup is broken. It is working as designed. The sweep, which groups unread Slack, Teams and Gmail messages by topic and drafts replies where one is needed, can save drafts in only two of those tools: Slack and Gmail. Claude can't save drafts in Teams. Teams messages are still read through the Microsoft 365 connector and can still get replies written for them, but those replies stay in the Cowork chat, which is where he should look for them.